An engineer at an online shop wants every incoming order email saved first and then passed to scripts that label it or raise an alert. Her current code tangles both jobs together in one long function full of special cases.

The email-agent demo (anthropics/claude-agent-sdk-demos, the Claude Agent SDK demos repository) separates these jobs with listeners, TypeScript scripts that run when a given event occurs. `EmailSyncService.syncEmails()` fetches new emails and loops over them, storing each one in the database before announcing it:

```typescript
async syncEmails() {
  const newEmails = await this.fetchNewEmails();

  for (const email of newEmails) {
    await this.storeEmail(email);
    await this.listenersManager.checkEvent("email_received", email);
  }
}
```

`checkEvent` runs every loaded listener whose configured event is `email_received`. Each handler decides whether the email matters and calls context methods such as `addLabel` or `notify`, so the special cases move out of the sync loop.